Shell profiles at a language-exchange app export several variables for day-to-day development. One developer there is about to restore a backup of self-hosted Claude Managed Agents on Docker Compose, with four terminal tabs open.

She should pick one terminal, prepare it, and run every `docker compose` command of the restore from it. The first cleanup is:

```bash
unset ANTHROPIC_BASE_URL ANTHROPIC_API_KEY ANTHROPIC_AUTH_TOKEN
```

If these stay set, Compose passes their values to the server, and the server uses them for model calls. The second cleanup is:

```bash
unset CMA_SANDBOX_WORKSPACE_KEEP
```

Idle cleanup is turned off in preparation for a restore, and a value for this variable in the terminal can turn it back on. With both commands run in the chosen tab, she closes the other three so that no Compose command lands in an unprepared shell.